**My mom's recipe card is faded, stained, and full of her own shorthand and vague amounts. I assume it's too far gone for Claude to read?**

It is worth uploading. Given a photo or file of a recipe card, Claude can read the handwriting, interpret abbreviations and understand how the recipe is structured, even when the card is faded or damaged.

The loose quantities are something you can ask Claude to fix in the same request. For example: "Decode the handwriting, convert vague measurements into precise amounts, and write clear steps." That prompt covers the transcription, the measurements and the instructions, so the old card becomes a recipe that is practical to cook from.